**Q: A request in a Claude Message Batch either works or fails, right? I'm sketching a two-arm `match` in Rust.**

There are four outcomes: succeeded, errored, canceled and expired. With the Anthropic Rust SDK, you match `line.result`, the outcome on each result line, against the `MessageBatchResult` enum. Give `Succeeded` and `Errored` their own arms, and add an `other =>` arm that reports canceled or expired requests through `other.kind()`:

```rust
let id = line.custom_id;
match line.result {
    MessageBatchResult::Succeeded(result) => {
        println!("[{id}] {:?}", result.message.stop_reason);
    }
    MessageBatchResult::Errored(result) => {
        eprintln!("[{id}] {:?}", anthropic::ErrorEvent::from(&result.error).kind());
    }
    other => eprintln!("[{id}] {}", other.kind()), // canceled or expired
}
```

Import `MessageBatchResult` from `anthropic::types::messages::batches`. In the `Succeeded` arm, check the stop reason before using the text, since the message may have been refused or cut off.